**Rolling back or promoting a plugin build in Claude Enterprise**

Suppose a release of an organization-owned plugin misbehaves, or a newer build is stored but members have not received it yet. Neither case calls for a fresh upload: the plugin can be pointed at an existing version, older for a rollback or newer for a promotion. The version history gains no entry, and by the time the call returns the plugin object, the switch has already reached members. The Claude Enterprise Plugins API does this through `POST /v1/organizations/plugins/{plugin_id}`, authorized by an Enterprise Admin API key carrying `write:plugins`.